**`workspace_id` and `user_id` in Update Workspace Member**

`workspace_id` and `user_id` are the two path parameters of Update Workspace Member, the beta Claude API endpoint that changes a User's workspace role. Both are strings. `workspace_id` is the ID of the Workspace, and `user_id` is the ID of the User. They fill the placeholders in this path:

```
/v1/organizations/workspaces/{workspace_id}/members/{user_id}
```

The Workspace ID comes first in the URL and the User ID comes last.